**Accepted former name (Claude Tag Bundle repositories)**

An accepted former name is an outdated repository or GitHub organization name that Update Bundle Repositories lets through because something else now holds it. In the Claude Tag API, a beta for Claude Enterprise organizations, such a request has two effects on the Bundle. It grants access to whatever took the name, and it removes a renamed repository or GitHub organization that you left out. A saved copy of a list that hasn't kept up with GitHub renames can therefore give Claude access to a repository that you never meant to grant.